**`plansDirectory` in Claude Code**

`plansDirectory` is a Claude Code setting that was added in version 2.1.9, released January 16, 2026. It let users customize where plan files are stored, so the location of those files became a matter of configuration. An installation can be checked against that version number by running `claude --version`.